**Briefing for a security reviewer: the three kinds of record under EFS**

An organization that gets Enterprise Frontier Safeguards (EFS, in beta) on Claude Platform on AWS can accumulate three different kinds of record. They differ in what they hold, what starts them and what the customer controls.

**Organization activity (Compliance API).** The Compliance API turns on when the EFS terms are accepted and starts recording activity. In a Claude Console organization that has EFS, the customer can't turn it off on its own.

**Anthropic personnel access (Access Transparency).** This record shows access by Anthropic staff to the data that Access Transparency covers. It is enabled workspace by workspace. On Claude Platform on AWS, it starts when EFS is turned on for a workspace or when a customer-managed key is attached to one. Both actions are also triggers on Claude Platform and on Claude Models on Google Cloud (Anthropic managed), where turning off Anthropic Human Review for a workspace is a third. Once enabled, it stays on. For an inventory of the organizations and workspaces that have it, ask the Anthropic account team.

**Copies of API requests and responses.** After the organization gets access, a workspace that is configured to retain data may keep such copies. This applies to Anthropic-managed storage and to the customer's own bucket alike. The customer's team can read a copy in only two situations:

- **Safety Case and Transcript storage** is connected.
- Anthropic has flagged the copy for the customer's review.

Later reconfiguration of the workspace or the organization doesn't remove copies that were already kept.

**Suggested review questions**

1. Which workspaces retain data today, and in which storage?
2. Which workspaces will get EFS or a customer-managed key?
3. Will **Safety Case and Transcript storage** be connected?